**Q: Can I remap the keys on Claude Code's effort slider?**

Claude Code 2.1.284 made that possible. The release added three keybinding actions for the slider that the `/effort` command shows: `effortSlider:decreaseEffort`, `increaseEffort` and `toggleUltracode`. With these actions, the slider's arrow keys and Tab key can be rebound in `keybindings.json`. The third action relates to another change in 2.1.284, which made Ultracode its own toggle in `/effort`, switched with Tab and able to stay on at any effort level. If you would prefer different keys for lowering effort, raising effort or toggling Ultracode, these are the actions to bind.